**Troubleshooting JSON extraction with Claude tool use (Python)**

These entries apply to the article summary code in the Claude Cookbook recipe "Extracting structured JSON using Claude and tool use" (April 3, 2024), which runs on the Anthropic Python SDK with `claude-haiku-5-5`. There, a custom tool named `print_summary` describes the desired JSON in its `input_schema`.

**The script prints "No JSON summary found in the response."**
This is the recipe's own fallback message. The result variable starts as `None` and changes only when a matching block turns up in the response:

```python
json_summary = None
for content in response.content:
    if content.type == "tool_use" and content.name == "print_summary":
        json_summary = content.input
        break

if json_summary:
    print("JSON Summary:")
    print(json.dumps(json_summary, indent=2))
else:
    print("No JSON summary found in the response.")
```

A block must pass two tests: its `type` equals `"tool_use"` and its `name` equals the tool's name. Check that the string in the loop is identical to the `name` in the tool definition. Compare the prompt with the recipe's as well. The recipe encloses the input in XML-style tags such as `<article>` or `<document>` and closes with an explicit instruction, such as "Use the `print_summary` tool." or, for its entity example, "Use the print_entities tool."

**There is no `print_summary` function to call.**
None is needed. The recipe never runs an implementation of the tool. The data is `content.input`, the input that Claude wrote for the tool call.

**The output has a `counterpoint` field that `properties` does not define.**
The `print_summary` schema names `counterpoint` in its `required` list while omitting it from `properties`. The sample output from the run configured with `claude-haiku-5-5` included a `counterpoint` string anyway.